**Q: I'm writing a meeting event listener against Zoom Windows SDK v6.7.2.26830. Which callbacks do I always have to override?**

For `IMeetingServiceEvent` in v6.7.2.26830, the build-errors guide in the Zoom plugin for Claude marks eight methods as "Required by ALL versions":

```cpp
void onMeetingStatusChanged(MeetingStatus status, int iResult) override;
void onMeetingStatisticsWarningNotification(StatisticsWarningType type) override;
void onMeetingParameterNotification(const MeetingParameter* param) override;
void onSuspendParticipantsActivities() override;
void onAICompanionActiveChangeNotice(bool isActive) override;
void onMeetingTopicChanged(const zchar_t* sTopic) override;
void onMeetingFullToWatchLiveStream(const zchar_t* sLiveStreamUrl) override;
void onUserNetworkStatusChanged(MeetingComponentType type, ConnectionQuality level,
                               unsigned int userId, bool uplink) override;
```

One more method, `onAppSignalPanelUpdated`, is listed separately and is required when `WIN32` is defined. A listener that leaves a pure virtual method unimplemented fails with error C2259, "cannot instantiate abstract class".